Server-side fallback, the Claude API beta that retries a refused request on another model, has two stream-only exceptions for structured outputs and strict tool use. They apply when the requested model or a fallback model is later than Claude 5.5. The first is a refusal that cuts off a strict tool call. The second is a stream that has already delivered text on a request with a JSON output format. In either case, the refusal comes back with no further fallback attempt.